**Monday's deploy, Wednesday's hand edit**

On Monday a deployment pipeline stores new instructions for a Slack channel where Claude answers mentions. On Wednesday a colleague rewrites those instructions in claude.ai. Wednesday's version applies, simply because it is newer, and the outcome would be the same had the edit come from Slack. The pipeline's value gets no priority. This is how shared settings work for the Claude Tag API, a beta available to Claude Enterprise organizations: the later change wins, whatever its origin.